# Full content is chosen per destination and per SDK client

Full content (`content` in the Anthropic SDK) is the OpenTelemetry content mode that puts model prompts and responses on Claude spans. It isn't one global switch, because every destination and every SDK client has a content mode of its own. Select it while adding a destination or while configuring the SDK. After export, the observability platform holds the text under its own access and retention settings, which you should check against your organization's requirements. A HIPAA or FERPA data-handling restriction with Anthropic keeps destinations at metadata only regardless.